An eligible organization that wants Claude's most capable models, such as Claude Fable 5.2, may need its Sealed Safety Data to reside in its own cloud account. Sealed Safety Data means prompts, responses, and model reasoning in Anthropic's encrypted format. The organization provides a bucket for it, and this arrangement is called customer-owned storage, one component of the beta Enterprise Frontier Safeguards (EFS) offering. The cloud provider bills for that storage as usual, including reads, writes, and data egress.